Claire supports two client companies as a contract administrator. Developers at both send her screenshots of Claude Code refusing prompts with `one of these is missing, too long, or can't be used`, but the words after the colon differ, and she can't find fields with those names.

The names map to in-app sign-in fields on the **Connection** page of each Enterprise Admin Console. For `clientId, clientSecret, scopes`, she fills in **Google OAuth client ID** and **Google OAuth client secret**, then checks **Google OAuth scopes**. For `tenantId, clientId, authFlow`, she fills in **Entra ID tenant ID** and **Entra ID client ID**. The tenant ID is the value labelled **Directory (tenant) ID** on the app registration. Claude Code keeps refusing each prompt until the fields are corrected.